Planning a ski-trip assistant, a developer knows that Claude should trim lengthy resort pages down to lift hours and snow reports, but sees three dated identifiers that all promise trimming and cannot tell them apart.

They are versions of Claude Platform's web fetch tool with dynamic filtering, in which Claude writes and runs code to filter fetched content before it enters the context window (Claude 4.6 and later models and Claude Mythos Preview):

- `web_fetch_20260209` provides dynamic filtering only.
- `web_fetch_20260309` provides dynamic filtering and cache bypass.
- `web_fetch_20260318`, the latest, supports dynamic filtering and adds response inclusion control for agentic workflows.

The chosen identifier goes in the tool's `type` field, beside `"name": "web_fetch"`. Because all three use dynamic filtering, none is eligible by default for Legacy ZDR or EFS ZDR (Zero Data Retention). Microsoft Foundry deployments hosted on Azure support none of the three.